A new assistant professor in immunology has a rough interest in tissue-resident immune cells and wants help that runs from the first brainstorm to a plan her lab can carry out. One conversation about one worry would not be enough.

The Bio-Research plugin in Anthropic's knowledge-work-plugins GitHub repository has a piece built for this. Its scientific-problem-selection skill includes a reference file, `bio-research/skills/scientific-problem-selection/references/09-meta-framework.md`, titled Skill 9, "Meta-Framework - Complete Problem Selection Workflow." It is a meta-skill, meaning that it orchestrates other skills: it guides the user through Skills 1-8 in a systematic, iterative way. The span runs from ideation through execution planning, with literature searches integrated along the way and coherent documentation of the results. The plugin can be used with Cowork or installed directly in Claude Code.